A subagent in Claude Code can work at a different effort level from the session that started it. Choose among `low`, `medium`, `high`, `xhigh` and `max`, keeping in mind that the levels on offer vary by model, and write the choice in the `effort` field of the subagent's frontmatter. The field beats the session effort level when the agent runs as a subagent. If the setting seems to have no effect, check for the `CLAUDE_CODE_EFFORT_LEVEL` environment variable, which `effort` can't override.